**Q: Our support lead rewrites our agent's prompt every week or two. Right now it's a string inside a Python setup script that calls `agents.create()` for Claude Managed Agents. Is that the right home for it?**

It works, but a config that a person keeps editing is better kept as a file. For any agent or environment (the template for provisioning the container where tools run) that a human maintains, the recommended approach is to define it in version-controlled files and sync them with the `ant` CLI's `ant apply` command, either by hand or from CI.

The SDK's `agents.create()` call is the in-code equivalent. Keep it for cases where your software has to provision agents programmatically. A prompt that your support lead edits is the human-maintained case, so move it to a file and sync it with `ant apply`.